**Q: What goes in an "eval dataset"? My Claude prompt just takes a user's question.**

An evaluation dataset is a collection of sample inputs that you merge into your prompt template. Creating it is step 2 of the prompt evaluation workflow in the Claude Academy course on Claude with Amazon Bedrock. Suppose your Python template looks like this:

```python
prompt = f"""
Please answer the user's question:

{question}
"""
```

Its only input is the user's question, so the dataset is a set of different questions to test with. The course example uses three:

- What's 2+2?
- How do I make oatmeal?
- How far away is the Moon?

Each question fills the `{question}` placeholder to make a complete prompt for Claude.